**Why an agent cannot fetch a URL that is new to the session**

A URL that has not yet shown up anywhere in a session will not be opened by the agent's fetch tool, even when its domain is on the tool's domain list. Prior appearance in the session is a separate requirement. In Claude Managed Agents, a beta feature, this restriction belongs to `web_fetch`, the tool for opening URLs that executes on Anthropic's servers.